`--beta <header>` in the Anthropic CLI (`ant`) exists to override the `anthropic-beta` request header. Routine use of beta resources doesn't call for it. Any command whose resource starts with `beta:`, such as those for agents, sessions or vaults, already goes out with the right header, chosen by the CLI. The command below works without the flag.

```sh
ant beta:agents list --format json
```